`msg_type: 3` is the media handshake request in the RTMS lifecycle guide of the partner-built Zoom plugin (anthropics/knowledge-work-plugins). The client sends it as soon as the Zoom RTMS media WebSocket opens. Its fields are `protocol_version: 1`, `meeting_uuid`, `rtms_stream_id`, `signature`, `media_type`, `payload_encryption` and a `media_params` object. The `meeting_uuid` field holds the meeting UUID, or the `session_id` when the stream comes from Video SDK. The guide's example, shown here without `media_params`, sets `payload_encryption` to false:

```javascript
msg_type: 3,                  // Media handshake request
protocol_version: 1,
meeting_uuid: idValue,        // meeting_uuid or session_id
rtms_stream_id: streamId,
signature: signature,
media_type: 9,                // Audio + Transcript
payload_encryption: false,
```